A platform engineer named Tomasz already has a script that reads one group of his organization's settings from Anthropic. His manager now asks him to make the script able to change those settings too, and he starts hunting for a second URL.

No second URL is needed. In the Claude API, Update Compliance Settings uses the very path that Get Compliance Settings uses, and the HTTP method decides which operation runs:

```
GET  /v1/organizations/compliance_settings
POST /v1/organizations/compliance_settings
```

GET retrieves the organization's Compliance Settings, while POST updates them. Tomasz keeps `/v1/organizations/compliance_settings` as a single constant in his script and adds a new function that sends POST to it whenever an update to the Compliance Settings is wanted.